Two test runs of a comic-script formatting tool consumed identical tokens with Claude Sonnet 4.6 on Claude Platform on AWS, yet the second cost 10 percent more. Comparing the requests, the developer finds one difference: the second run set `inference_geo: "us"`, and the first didn't set the parameter at all.

The `inference_geo` parameter chooses the geography for inference, and for Claude 4.6 and later models it changes the price. The default, `"global"`, is charged at standard pricing. The value `"us"`, which requests US-only inference, applies a 1.1x multiplier. For Sonnet 4.6, base input goes from $3 to $3.30 per million tokens and output from $15 to $16.50.

The tool has no need for US-only inference, so the developer removes the parameter or sets `inference_geo: "global"` to return to standard rates.